**How many beta values do I need for agent event notifications?**

*Writing the setup notes for our team. One header or several?*

One. Webhooks for Claude Managed Agents list a single required beta header:

```
managed-agents-2026-04-01
```

It is required because Managed Agents webhooks are a beta feature, and beta headers are how you reach features that aren't yet part of the standard Claude API. Nothing else appears in the required list for webhooks. Keep this value distinct in your notes from `webhook-id`, `webhook-timestamp` and `webhook-signature`, which are the headers Anthropic attaches to each delivery so your server can verify it.